**Finding information in a retrieved Bedrock memory version**

A developer reading a memory version (one recorded change to a memory) from the beta Claude API on Amazon Bedrock can sort its fields by purpose. Identifiers sit in `id`, `memory_id`, and `memory_store_id`. The change appears in `operation`, for example `"created"`, alongside `created_at` and `created_by`. The memory's data is covered by `path`, for example `"/preferences/formatting.md"`, plus `content`, `content_sha256`, and `content_size_bytes`. Redaction has `redacted_at` and `redacted_by`, and `type` holds `"memory_version"`. All of these fields appear in the example 200 response of the Retrieve a Memory Version endpoint.